**`memories.retrieve` only shows me the latest text. Where's the older content?**

That is how the call works. In a Claude Managed Agents memory store (public beta), `memories.retrieve` always gives back the current head, meaning the memory as it stands now. History lives behind a separate set of endpoints for memory versions, the immutable `memver_...` snapshots recorded on every change. In the Python SDK they sit under `client.beta.memory_stores.memory_versions`:

```python
# current head
mem = client.beta.memory_stores.memories.retrieve(memory_id, memory_store_id=store.id)

# history
for v in client.beta.memory_stores.memory_versions.list(store.id, memory_id=mem.id):
    print(f"{v.id}: {v.operation}")
```

Use the first call when you want today's content and the second when you need to see how the memory got there.